**How do Claude smart reports handle a session where someone drafted a discrimination complaint or a whistleblower report?**

Both belong to the restricted topic called harassment, whistleblower, or legal. In smart reports on Claude Enterprise plans, that category covers harassment or discrimination complaints, whistleblower reports, and privileged legal content about the workplace.

A smart report normally summarizes the sessions it analyzes from a team's Claude usage. When Claude identifies a session as involving this topic, though, the session feeds only the aggregate analysis, and no session summary is shown. The person creating the report also can't ask custom questions on the topic, through a customized template question or one written from scratch. Both protections are always on and can't be turned off.